Mei, an operations administrator at an engineering consultancy, added the report-running permission to the company's own team lead role. A lead then messages her to say he still can't produce a report on his team's Claude usage.

The missing piece is his scope. In Claude Enterprise, the **Smart Reports delegated admin** permission can come from an organization's own role, but adding it to a role doesn't say which people a holder may report on. Someone must still set that for each person.

An Owner, a Primary Owner, or someone in a custom role with both **Analytics** and **Identity & Access** permissions goes to **Analytics > Smart reports** and clicks **Manage access**. They find the lead under **Add people**, then choose his groups, departments, or cost centers under **Can run reports on**. He isn't notified when access is given, so Mei should tell him herself.